A model-railway layout planner keeps each hobbyist's chat in a message thread, an append-only conversation on the Claude Messages API. Its developer wants long chats shortened at about 100,000 tokens, with a custom prompt telling the summary to list every track measurement.

Threshold compaction (beta) summarizes older context once input tokens reach a trigger, and a thread allows only half of this plan. The custom `trigger` is fine. Custom `instructions` are not: a thread accepts the `compact_20260112` edit only with `pause_after_compaction` set to `true` and no `instructions`. Any other form returns a 400 error.

```json
"context_management": {
  "edits": [{
    "type": "compact_20260112",
    "trigger": {"type": "input_tokens", "value": 100000},
    "pause_after_compaction": true
  }]
}
```

This form works on the Claude API, Claude Platform on AWS, and Claude in Microsoft Foundry. Requests need the beta headers `message-threads-2026-08-12` and `compact-2026-01-12`.